The division by four in `uvSize = ySize / 4`, from the Zoom plugin's Send Raw Video example for the Windows Zoom Video SDK, comes from halving both dimensions for the color planes.

```cpp
int uvWidth = width / 2;
int uvHeight = height / 2;
```

Brightness, the Y plane, gets its own buffer of `ySize` bytes, equal to width times height, while U and V each get a buffer a quarter as large. This three-plane layout is YUV420, also called I420.